**Q: How do I push an agent definition to Claude Managed Agents from the command line, and where do I find its ID afterward?**

Agents and environments are version-controlled definitions. Write each one as a file, then sync with `ant apply` (`ant` 2.18.0 or newer):

```sh
ant apply --dry-run -v agents/<name>.md environments/<name>.yaml
ant apply agents/<name>.md environments/<name>.yaml
```

The first command prints the plan and changes nothing. The second asks and then creates the resources; rerun it after an edit to update them. The resulting IDs land in `claude-lock.json`. Keep that file beside the definitions and commit both, because without it the next `ant apply` creates duplicates. Name the files explicitly: passing `.` or a directory also creates anything else that looks like a resource.